Usage credits on a seat-based Claude Enterprise plan are turned on by an Owner or Primary Owner logged in to the organization, who clicks "Enable" in Usage credits. A prompt then asks for monthly spend limits, which can be set for the organization as a whole, by seat tier, or for individual members. With the feature on, members can continue working after reaching their seat's included usage limit.